A student who has offered to help at Anthropic's developer event in Tokyo is unsure whether the behavior rules are meant for ticket holders only, or for unpaid helpers like her as well. The Code with Claude 2026 Code of Conduct answers that it applies to her. All attendees, speakers, sponsors and volunteers must agree to abide by it, and the document covers the conference in San Francisco, London and Tokyo. Anthropic enforces it throughout the conference, with the stated expectation that everyone will work together toward a safe, inclusive and productive environment for all participants. If she meets a capitalized term that the Code of Conduct leaves undefined, she should look in the Code with Claude Terms & Conditions. The Code of Conduct forms part of those Terms & Conditions and takes such definitions from them.